**Decision guide: where a piece of slash command documentation belongs**

For authors of Claude Code slash commands, the command-development skill in the plugin-dev plugin (repository anthropics/claude-plugins-official) names four homes for documentation. The questions below sort a piece of writing into one of them.

*Is it core usage, an example or an inline explanation?* It goes in the command file itself.

*Does it cover installation, configuration or troubleshooting?* It goes in the README. According to the skill, commands should have companion README files. Its template opens with a brief description of what the command does and continues through Installation, Usage, Arguments, Examples, Configuration, Requirements, Troubleshooting, Contributing, License and Support.

*Is it a detailed guide, a tutorial or API reference material?* Separate docs are the place for it.

*Is it an implementation detail that a maintainer needs?* It belongs in comments. The skill's MAINTENANCE NOTES template is an HTML comment with seven sections: CODE STRUCTURE, DEPENDENCIES, PERFORMANCE, SECURITY CONSIDERATIONS, TESTING, FUTURE IMPROVEMENTS and RELATED FILES. CODE STRUCTURE pairs line ranges with their purpose, and FUTURE IMPROVEMENTS holds TODO items. An excerpt:

```markdown
<!--
MAINTENANCE NOTES:

CODE STRUCTURE:
  - Lines 1-50: Argument parsing and validation
  - Lines 51-100: Main processing logic
  - Lines 101-150: Output formatting
  - Lines 151-200: Error handling
-->
```

*Does it record what changed between releases?* The skill's documentation-patterns reference shows version history kept in another HTML comment in the command file. It starts with VERSION, LAST UPDATED and AUTHOR, followed by a CHANGELOG with dated entries, then MIGRATION NOTES, DEPRECATION WARNINGS and KNOWN ISSUES.